A real estate listing tool has its own function named `zoom` that enlarges a stored property photo. After the team adds desktop control, some photo requests end up capturing part of the screen, because the router looks only at the name.

On the Claude API, a custom tool can share a name with a member of the computer use toolset (`computer_toolset_20260801`) in the same request. What marks a block from Claude Opus 5.5 as a computer action is `toolset_name`:

```json
{"type": "tool_use", "id": "toolu_...", "name": "zoom", "toolset_name": "computer", "input": {"region": [100, 200, 400, 350]}}
```

The router should therefore dispatch on the pair (`toolset_name`, `name`): `("computer", "zoom")` goes to the screen handler, and the custom `zoom` goes to the photo function. A later toolset version can also add members, so a name that is free of conflicts today may collide later.